3D Terrain Design for Games is a plugin listed on the Claude marketplace. Its purpose is to put a real mountain, island or canyon into a game. The user names the place, and the plugin provides that place's landscape for one of three game engines: Unity, Unreal Engine or Godot.